On busy sale days, a concert ticket finder built with `claude-opus-5-6` on the Claude API gets throttled by the venue's seat-availability service. The developer's handler reports each such failure to Claude as `"failed"` and nothing more.

That word reaches Claude in a `tool_result` block, the block that carries a tool's outcome back to the model, and it leaves out what Claude needs to recover or adapt without guessing. An instructive message covers two things: what went wrong and what Claude should try next.

```json
{
  "type": "tool_result",
  "tool_use_id": "toolu_01A09q90qw90lq917835lq9",
  "content": "Rate limit exceeded. Retry after 60 seconds.",
  "is_error": true
}
```

The first sentence identifies the problem as throttling, and the second gives the next step along with a waiting time. The `is_error` flag marks the result as a failure. Claude might call the tool again after an error, so the app's loop should also limit its retries.